**Support reply: "Which Claude models and platforms cover refusals and fallback, and what are the catches?"**

Thanks for writing in. A refusal is a response with `stop_reason` set to `refusal`, and fallback means sending that request to another model. Here is the coverage you asked about.

**Models.** Twelve are supported:

- Fable: `claude-fable-5-2`, `claude-fable-5-1`, `claude-fable-5`
- Mythos: `claude-mythos-5-2`, `claude-mythos-5-1`, `claude-mythos-5`
- Opus: `claude-opus-5-6`, `claude-opus-5-5`, `claude-opus-5`
- Sonnet: `claude-sonnet-5-6`, `claude-sonnet-5-5`
- Haiku: `claude-haiku-5-5`

**Platforms.** The feature is marked stable on seven: Microsoft Foundry, Claude Platform on AWS, Amazon Bedrock, Amazon Bedrock (bedrock-runtime), Claude Models on Google Cloud (Google managed), Claude Models on Google Cloud (Anthropic managed), and the Claude API.

**Catches by retry method.** The stable label doesn't extend to the two built-in methods, which are still in beta.

With server-side fallback, the API retries within the one request you sent, but you can name only permitted models. With client-side fallback in the SDK, each retry goes out as another request.

If you write the retry yourself, pay attention to fallback credit. It lets you avoid paying for a second cache write, and you have to redeem it. One exception applies when Resumable Messages is turned on: a refusal can then return a token to resume on another model, and that token stands in for the fallback credit token.

Tell us which method you're leaning toward and we can go through its trade-off against your setup.